An Owner at an architecture firm spent a trial period keeping 30 categories of Microsoft 365 documents away from Claude. The trial is over, and she has started removing entries from the list one at a time.

Her list belongs to sensitivity label blocking, a beta for Claude Enterprise plans that stops Claude from working with content carrying chosen Microsoft Purview sensitivity labels. To stop blocking all of her organization's labels, she can disconnect the firm's Microsoft Entra tenant from Claude.

Two things survive the disconnect. If another Claude organization is connected to the same tenant, the labels that organization blocks stay blocked in the Microsoft 365 connector, so some files may still be refused. The approval given to Claude in Microsoft Entra also remains until an admin removes it in Microsoft Entra.